# How to drive a subagent loop from `stop_reason` (Claude API, Python SDK)

These steps follow Anthropic's orchestration-mode example, in which `claude-opus-5-6` delegates subtasks to subagents. A subagent is a nested agent loop holding a `bash` tool and a custom `report_findings` tool.

1. Bound the loop with `for _ in range(MAX_SUBAGENT_TURNS)`.
2. Open `client.messages.stream(...)` in a `with` block, passing `model`, `max_tokens=64000`, `system`, `output_config={"effort": EFFORT}`, `tools=[BASH_TOOL, REPORT_TOOL]`, `messages` and `timeout=REQUEST_TIMEOUT_SECONDS`. Read the reply with `response = stream.get_final_message()`.
3. Append the assistant content before branching.
4. Send another request on `pause_turn`. For any reason other than `tool_use`, return the text.
5. Run the tools, producing one `tool_result` per `tool_use` block.

```python
messages.append({"role": "assistant", "content": response.content})
if response.stop_reason == "pause_turn":
    continue
if response.stop_reason != "tool_use":
    text = "".join(
        block.text for block in response.content if block.type == "text"
    )
    if response.stop_reason == "max_tokens":
        text += "\n\n(warning: subagent response was truncated at max_tokens)"
    return text
tool_results = []
report = None
for block in response.content:
    if block.type != "tool_use":
        continue
    match block.name:
        case "report_findings":
            report = json.dumps(block.input, indent=2)
            output, is_error = "Findings recorded.", False
        case "bash":
            output, is_error = handle_bash_block(block)
        case _:
            output, is_error = f"unknown tool: {block.name}", True
    tool_results.append(
        {
            "type": "tool_result",
            "tool_use_id": block.id,
            "content": output,
            "is_error": is_error,
        }
    )
if report is not None:
    return report
messages.append({"role": "user", "content": tool_results})
```

`handle_bash_block` is the application's local shell handler, which returns the output and an error flag. A report finishes the subagent, and its JSON-serialized input becomes the result. Without a report, all of the turn's results travel in one user message. A tool name the loop does not know is answered with an error result.

After the `for` loop, return `"(subagent hit the turn limit before finishing)"` to cover the case where the turns run out.